**The `role` parameter on invites and member updates**

`role` appears on two Claude Admin API methods in the Python SDK. On `invites.create` it sets the role for a person invited by `email`. On `users.update` it changes the role of an existing member, identified by a `user_...` ID. Removal uses the same kind of ID with `users.remove`.

```python
client.beta.organization.invites.create(email="user@example.com", role="developer")
client.beta.organization.users.update("user_...", role="developer")
client.beta.organization.users.remove("user_...")
```